**Worked example: from running a Claude Quickstart to proposing a change**

A developer wants to try the Financial Data Analyst, one of the projects in Claude Quickstarts, the anthropics/claude-quickstarts repository of starter applications for the Claude API. This quickstart uses Claude with interactive data visualization to analyze financial data via chat.

She begins with the general steps that the repository's README gives for its projects:

1. Clone the repository.
2. Navigate to the specific quickstart directory.
3. Install the required dependencies.
4. Set up the Claude API key as an environment variable.
5. Run the quickstart application.

Because every quickstart carries its own README and setup instructions, she follows the Financial Data Analyst's version for the specifics.

Once the application is running, she decides to customize it and checks how the code is licensed. The top-level README says that Claude Quickstarts is under the MIT License and that the details are in the repository's LICENSE file, so she opens that file to read the terms.

While working, she thinks of an improvement to the project. The README says that contributions to the repository are welcome and offers two ways to make one: opening an issue or submitting a pull request. She could describe the improvement in an issue, but she has already written the change, so she submits a pull request. Had she thought of an entirely new quickstart project instead, the invitation would have covered that too, through either of the same two routes.